Working from a café, freelance app developer Kenji switches on his VPN (a virtual private network) out of habit before opening his terminal. His chatbot prototype, which calls the Claude API, now fails with a connection error, and retrying the same request again and again changes nothing.

The VPN deserves attention here. When troubleshooting a Claude API connection error, ensure that you are not using a VPN when running the request. Kenji should turn the VPN off and then send the request again. The reason is that this error usually signals an issue on the user's end, and a VPN is one of the potential causes, along with the firewall and the network. Should the error persist without the VPN, he can check whether firewall rules or network restrictions are blocking the connection to the Claude API endpoint.